**Porting a Python service to C#, and the py-spiffe code has to go. How does the new version hand its SPIFFE identity to Claude?**

Use the file-based method, which works in every Anthropic SDK language. Fetch the JWT-SVID (SPIFFE's signed JWT) with your runtime's SPIFFE Workload API client, or run `spire-agent api fetch jwt`, and write the token to a file. Point the SDK at that path:

```bash
export ANTHROPIC_IDENTITY_TOKEN_FILE=/var/run/secrets/anthropic.com/token
```

Also set `ANTHROPIC_FEDERATION_RULE_ID`, `ANTHROPIC_ORGANIZATION_ID`, `ANTHROPIC_SERVICE_ACCOUNT_ID` and `ANTHROPIC_WORKSPACE_ID`. The SDK reads the file on every token exchange with the Claude API, so it picks up the most recently written SVID. spiffe-helper can keep a fresh one in that file for you.